# Exercise: read the response and choose the next move

Your client uses programmatic tool calling on the Claude API with `claude-opus-5-6` and the `code_execution_20260120` tool, the earliest version that supports the feature. Claude's code calls your tools from a container, pauses, and resumes when you send results. After each such continuation, one of two things happens: the code pauses again with more programmatic `tool_use` blocks, or it completes and Claude carries on with the turn.

**Response A** has `stop_reason: "tool_use"` and two `tool_use` blocks. Both have a `caller` whose `type` is `code_execution_20260120`.

**Response B** looks like this (strings shortened):

```json
{
  "content": [
    {
      "type": "code_execution_tool_result",
      "tool_use_id": "srvtoolu_abc123",
      "content": {
        "type": "code_execution_result",
        "stdout": "Top 5 customers: [...]",
        "stderr": "",
        "return_code": 0,
        "content": []
      }
    },
    {"type": "text", "text": "I've analyzed the purchase history from last quarter. ..."}
  ],
  "stop_reason": "end_turn"
}
```

**Questions**

1. Which fields separate A from B?
2. What does the client send after A?
3. Where in B is the script's printed output, and which run produced it?
4. Where is the answer for the user?

**Answers**

1. Look at `stop_reason` and at the `caller` of each `tool_use` block. The value `"tool_use"` together with a caller naming a code execution version marks a pause.
2. One user message containing two `tool_result` blocks, one for each pending call. The client then repeats the same check on the next response.
3. It is in `stdout` of the nested `code_execution_result`, beside `stderr`, `return_code` and `content`. The outer `tool_use_id`, `srvtoolu_abc123`, is the ID of the `server_tool_use` block that ran the code.
4. In the `text` block after the `code_execution_tool_result`. The `"end_turn"` stop reason shows that this is the final response.